**I assumed automatic caching on the Claude API is stuck at five minutes. Is one hour only possible with per-block markers?**

Five minutes is only the default. Automatic prompt caching is switched on by a `cache_control` field at the top level of the request, and that field also accepts `ttl: "1h"` to give the cache entry a one-hour TTL (time to live):

```json
"cache_control": {"type": "ephemeral", "ttl": "1h"}
```

Leave `ttl` out and the automatic breakpoint gets the 5-minute lifetime. The 1-hour option has a 2× write price, so it mainly suits requests that share a prefix and start 5 to 60 minutes apart. Below five minutes, each read already refreshes the entry. The top-level field works only on models and platforms that offer automatic caching.